Ravi has a script that shortens noisy test output, and he wants Claude Code to apply it every time Claude is about to run a shell command, without being reminded.

A PreToolUse hook with the `Bash` matcher does this: it runs his script before every Bash tool call. He adds it to settings.json:

```json
{
  "hooks": {
    "PreToolUse": [
      {
        "matcher": "Bash",
        "hooks": [
          {
            "type": "command",
            "command": "~/.claude/hooks/filter-test-output.sh"
          }
        ]
      }
    ]
  }
}
```

The example filter script needs `jq` installed. Ravi creates the folder, saves the script there as `filter-test-output.sh`, and makes it executable:

```bash
mkdir -p ~/.claude/hooks
chmod +x ~/.claude/hooks/filter-test-output.sh
```

The `chmod +x` step comes after the file is saved, and the path in settings.json points to that same file.